**Q: What's the "hot 30" rule?**

It is the size convention for `CLAUDE.md` in the memory-management skill of Anthropic's productivity plugin. `CLAUDE.md` is the hot cache, the working-memory file that Claude is told to check first when decoding shorthand, and the rule keeps it under about 100 lines.

To stay that small, the file holds a limited selection: the top ~30 frequent contacts, the ~30 most common acronyms and terms, and active projects only. The complete record of people, terms and projects is kept in the `memory/` directory, where `memory/glossary.md` can grow indefinitely.